**We route customer calls through queues and shared lines on several Zoom sub accounts, and I'd like to script that setup. Which classic scope covers the queue, shared line and auto receptionist APIs?**

`phone:master` covers all three, according to the classic OAuth scopes reference in the Zoom plugin for Claude (anthropics/knowledge-work-plugins). It is the scope for viewing and managing all sub accounts' Zoom Phone information. For call queues, its associated APIs let you create, list and delete queues, add members, assign numbers to a queue, and fetch call queue recordings. For shared line groups, you can update or delete a group, and there are calls such as "Update a shared line group policy" and "Add a policy setting to a shared line group". Auto receptionists are included through "List auto receptionists", "Get an auto receptionist" and "Update an auto receptionist policy".